Claude Opus 5.6, Claude Sonnet 5.6 and Claude Opus 5.5 have thinking always on. In the Anthropic PHP SDK, a request to them can omit `thinking:` or send `['type' => 'adaptive']`, and the two are equivalent. The value `['type' => 'disabled']` returns a 400 at every effort level, and a thinking budget returns a 400 as well. This request runs with thinking on:

```php
$message = $client->messages->create(
    model: 'claude-opus-5-6',
    maxTokens: 16000,
    messages: [['role' => 'user', 'content' => 'Solve: 27 * 453']],
);
```